"No changes recommended" has two uses in the Claude API cost workflow `/claude-api cost-optimize`. It is the whole changes deliverable when no lever cleared the ranking floor, the bar a candidate saving has to pass. It is also one of three possible contents of the report's closing part, "Next step / approvals needed", the others being a measurement budget ask and an eval prerequisite. The outcome counts as a success and is stated plainly, without manufacturing a lever.